# The handoff report skeleton in claude-tag-oncall

Anthropic's claude-tag-oncall plugin, published in the GitHub repository anthropics/claude-tag-plugins, provides oncall skills for Claude Tag. One of them, `oncall-handoff`, produces the report that passes a rotation from the outgoing oncall to the incoming one. The skeleton for that report is the skill's `references/template.md` file. Claude is instructed to copy its headings, follow the guidance written under each, and then delete both the guidance and any section that would be empty.

The skeleton is a default. Where the team's playbook, runbook, imported custom-instructions doc, oncall memory, or a person in the channel defines a different template, the team's version is used.

A full report has five sections: TL;DR, Open items, Incidents, Alerts and pages, and Notes for next oncall. A quiet window produces fewer. The template's length test reads: "If the report does not fit on two phone screens, something in it is not carrying its weight."

Above the five sections sits a header:

```
**Oncall handoff: <rotation> — <start> to <end> <tz>** *(partial, as of HH:MM TZ)*
Outgoing: <name>
Incoming: <name>
```

The partial marker appears only if the window isn't over. Next comes a **Start here** line, which names the single most important item for the incoming oncall together with its next step and the thread link. It is always one item and never a list.

The TL;DR follows in two short sentences written for a reader with no context. They say whether anything is degraded right now, what is most likely to page the incoming oncall next, and which one open item must not be dropped. The TL;DR carries no jokes.